**Writing a state machine for Claude's streamed tool calls. Transitions, briefly?**

Three Messages API streaming events drive it, each with one action:

| Event | Condition | Action |
| --- | --- | --- |
| `content_block_start` | `type: "tool_use"` | Initialize `input_json = ""` |
| `content_block_delta` | `type: "input_json_delta"` | `input_json += event.delta.partial_json` |
| `content_block_stop` | Block has closed | Parse the accumulated string, with a guard |

The same three steps apply with and without fine-grained tool streaming, which a tool enables through `eager_input_streaming: true`. The guard on the last step matters because fine-grained streaming skips server-side validation, so the string might be invalid JSON. A response can also stop at `max_tokens` partway through a parameter.